**Q: Writing my manual checks up as Claude Code skills sounds like extra work. What's the argument for bothering?**

Delba de Oliveira, a member of the Claude Code team, makes the case in her July 22, 2026 article on verification loops. She argues that the more you can encode for Claude to follow, the more often Claude's response will land closer to what you want on the very first try. Encoding here usually means writing a check you keep doing by hand as a skill, a markdown file in `.claude/skills/`. In her view, the corrections you no longer have to make free up your attention for the individual work that no skill can write down for you.